A `read:analytics` key is the credential that Claude Enterprise organizations present to the Usage and Cost Analytics API, which is in beta and reports historical token usage and cost. Only after the primary owner has turned on the Analytics API in claude.ai does that owner create the key, also in claude.ai. The level at which it is created matters: a report that spans a parent organization's child organizations needs a `read:analytics` key made at the parent organization level.